After an upgrade rehearsal, the servers behind a school district's bus-route planning agent refused to start. The database administrator had kept two logins apart: one changes the schema, and the servers connect with the other. His stopgap was to hand out permissions on the new tables manually.

Self-hosted Claude Managed Agents covers this arrangement with a setting. When migrations run under a separate database role, the servers still need privileges on new tables in order to start. The setting's value is the role that the servers use, not the migration role, and its name depends on the platform:

* **Kubernetes:** `migrate.grantTo` in the server values file.
* **Docker Compose:** `store.migrate_grant_to` in `compose.config.yaml`.

This step belongs to every upgrade. He sets it in the new release's files while the old release is still running.